`anthropic.NewClient()` with an empty argument list resolves credentials from the environment, so a Go program using Claude Managed Agents carries no key in its code. It works with `ANTHROPIC_API_KEY`, with `ANTHROPIC_AUTH_TOKEN`, or with a profile from `ant auth login`. Prefer it for local development and avoid hardcoding keys.

```go
client := anthropic.NewClient()
```

The Anthropic Go SDK also offers `option.WithAPIKey("your-api-key")`, reserved for when a specific key must be injected.